A construction inspection app uploads very large site photos, and its developer has set `"oversized_image": "error"` on the embedded image blocks sent to Claude. Each request is first measured with the Claude API's `messages/count_tokens` endpoint. One day that step fails on a photo, and the developer considers skipping it and sending the message anyway.

Skipping would meet the same refusal. An embedded image block that sets `"oversized_image": "error"` is rejected by the token counting endpoint at count time exactly as the Messages API would reject it. The two behave alike on this setting, so the counting step doubles as an early warning. The app's error handling has to surround the `count_tokens` call as well as message creation, and on such a rejection it can ask the inspector for a smaller photo.